Rolling an AWS profile connection to Claude Platform on AWS out to more machines starts with one working device running Claude Desktop on 3P 19.9903.0 or later. With a profile you list the models yourself, so the third-party inference configuration window needs one or more under **Models** alongside the connection fields. A passing result from **Test connection** comes next, and then **Apply Changes** and **Save & Restart** put the settings into effect. Each device still needs the named profile prepared on it. The file that MDM distributes comes from the window's **Export** button.